**Q: When a site emails me a login code in the middle of a browser task, can Claude grab it so I don't have to dig through my inbox?**

Yes, if your organization allows it. On Team and Enterprise plans, you can have Claude find a one-time sign-in code in your connected apps, such as email. Claude then offers the code for you to approve.

Keep in mind that a code Claude finds stays in the chat and in any compliance logs. Availability also varies: the feature depends on the **One-time sign-in codes** organization setting, and some organizations don't have it at all, including those that have enabled HIPAA, zero data retention, or customer-managed encryption keys.